Priya builds backend services in a language that has no SDK support for Zoom RTMS, and she needs to know which messages open the connection before any meeting audio arrives. The manual WebSocket example in the RTMS skill of the partner-built Zoom plugin (anthropics/knowledge-work-plugins) lays out the order. RTMS uses a signaling WebSocket for control and a separate media WebSocket for data.

Her client starts on signaling by sending `msg_type` 1, SIGNALING_HAND_SHAKE_REQ, the initial handshake. The server answers with `msg_type` 2, SIGNALING_HAND_SHAKE_RESP, which carries the media URL she needs for the second socket. Once the media handshake succeeds, she goes back to the signaling socket and sends `msg_type` 7, CLIENT_READY_ACK, to say she is ready to receive media:

```javascript
signalingWs.send(JSON.stringify({
  msg_type: 7,              // CLIENT_READY_ACK
  rtms_stream_id: streamId
}));
```